**Glossary of Enterprise Frontier Safeguards setup terms (Claude Platform on AWS)**

**Beta status.** Enterprise Frontier Safeguards (EFS) is a beta feature. An organization uses it under its agreement with Anthropic, such as the Internal use only terms, the Commercial Terms of Service, and the Service Specific Terms.

**Access.** The organization-level step that precedes any workspace setup. Getting it leaves EFS off in every workspace, yet it turns on the Compliance API for the organization. Removing access goes through the Anthropic account team; there is no way to do it alone.

**Customer-owned storage.** A bucket in the organization's own cloud account, which on this platform is Amazon S3. The choice is partly reversible: the organization can change the bucket or stop using it, but stopping takes the workspace off EFS. Plan each bucket for one Anthropic organization only.

**Access Transparency.** A record of Anthropic personnel access to the data that it covers. Using customer-owned storage can turn it on permanently.

**Anthropic Human Review.** This must be off when customer-owned storage is used.

**Safety Cases.** With Anthropic Human Review off, reviewing these falls to people at the organization itself, so reviewers need to be part of the plan.

**Enterprise Frontier Safeguards card.** An option in the Claude Console's workspace settings. When it can be selected depends on whether the organization has a Legacy ZDR arrangement.

**Legacy Zero Data Retention (ZDR).** An arrangement that changes how the EFS workspace is made. The Claude Console doesn't allow the **Enterprise Frontier Safeguards** card on an existing workspace that is on **Legacy ZDR**, so such an organization creates a new workspace and selects the card during creation.